The formula integrity check in the 3-statement-model skill, found in Anthropic's financial-services GitHub repository, has three requirements. Cost of goods sold (COGS), sales and marketing (S&M), general and administrative (G&A), research and development (R&D) and stock-based compensation (SBC) must be driven by percent of revenue, with no hardcodes. Formulas must be consistent across projection years. The model must contain no #REF!, #DIV/0! or #VALUE! errors.